Gareth noticed a wrong step in his invoice-checking instructions and asked Claude in Claude Code to fix the file under `~/.claude/skills/synced/`. The correction worked that afternoon. A few days later the old step was back, and claude.ai had never shown the change.

Files in that folder are synced skills, which Claude Code downloads from a claude.ai account. The transfer runs in one direction: Claude Code downloads synced skills and never uploads them. An edit there, whether Gareth or Claude makes it, isn't saved to the claude.ai account, and a later sync can overwrite or remove it. To make the fix last, Gareth updates the skill on claude.ai. The next sync then downloads the new version to his terminal sessions.